**Handling `UnsupportedProtocolVersionError` in MCP**

*My client got `UnsupportedProtocolVersionError` back from an MCP server. What does it mean, and should I just give up on the request?*

Under Model Context Protocol (MCP) version `2026-07-28`, every request declares the protocol version it uses, and a server responds with `UnsupportedProtocolVersionError` when it doesn't support the version requested. The error is useful, because it lists the versions the server does support. Compare that list with the versions your client implements. If the two share a version, the client can retry the request using that mutually supported version. If they have none in common, the client can surface an error to the user. To select a version before sending other requests, a client can call `server/discover`.